# Questions and answers: retention, HIPAA and system messages inside `messages`

*What feature is this about?*
Mid-conversation system messages, which let an application using Claude's Messages API add operator instructions at a later point in `messages` and leave the top-level `system` field untouched.

*Does Claude Platform keep the added instruction for later requests?*
No. The capability concerns only the shape of the request. A `role: "system"` message is processed on the standard inference path, and once the response is returned nothing remains stored server-side.

*Can it be used under zero data retention?*
The feature is eligible for zero data retention (ZDR). That eligibility is not unconditional, because restrictions apply to Covered Models.

*What is its HIPAA status?*
Mid-conversation system messages are eligible.

*Which endpoint do those two statuses describe?*
They apply to `/v1/messages` when the request contains `role: "system"` messages.

*Is the Messages API the only way to change instructions mid-session?*
That depends on the platform. Claude Platform on AWS makes the feature available in Managed Agents as well, through a `system.message` event that applies to the current turn and all later turns. The ten supported models there are identical for both APIs: Claude Fable 5.2, Claude Fable 5.1, Claude Fable 5, Claude Opus 5.6, Claude Opus 5.5, Claude Opus 5, Claude Opus 4.8, Claude Sonnet 5.6, Claude Sonnet 5.5 and Claude Haiku 5.5.

*Is any text unsuitable for these messages?*
Raw tool output, retrieved documents and web content would gain operator-level authority in a system message. Such data belongs in `tool_result` blocks.